Restarting from the beginning is how a ski resort operator's transcript viewer reacts to any failure. On one very large session from a staff laptop, Anthropic's Compliance API answers a late page with a 429 whose `error.details.error_code` is `transcript_read_server_busy`, and the viewer throws away its progress.

The correct recovery on `GET /v1/compliance/apps/sessions/local/{session_id}/messages` keeps its place:

1. Wait the number of seconds in the `retry-after` header.
2. Send the identical request, with the same `page` value, or with no `page` if the original had none.
3. If the error returns, wait and resend the same way.

When `retry-after` is absent, the viewer falls back to exponential backoff: 1 second at first, doubling up to 60 seconds. An error that keeps recurring across runs goes to the company's Anthropic representative, along with the `request-id` response header.